**Q: Am I right that Claude Code guards against odd hidden characters in plugin marketplace names and in links it prints?**

You are. Claude Code 2.1.247 hardened plugin marketplaces in two ways: names containing control or invisible characters are rejected, and marketplace-supplied text in `/plugin` and `claude plugin` output is escape-safe.

The same version changed terminal hyperlinks in rendered markdown. A link renders as plain text when its target meets any of three conditions: it points at a network or automounter path, it contains a control character, or it leads with an invisible character. Note the difference between the last two. A control character counts anywhere in the target, while the invisible-character condition concerns the start of it.